**Forked subagent (Claude Code)**

A forked subagent in Claude Code is a subagent started with the subagent type set to `fork`:

```
subagent_type: "fork"
```

What sets it apart is its starting context. It inherits the full conversation it was spawned from, together with that conversation's prompt cache, and does not begin from a blank context. Everything the user has already discussed in the Claude Code conversation is known to the fork when it begins work.